Why should Claude report a label instead of estimating a child's over-the-counter dose? The right amount changes with the particular product and with how much the child weighs, the label is the most dependable place to find it, and for babies and toddlers a minor mistake can cause real harm. Anthropic includes that rationale in the medication dosing blocks (`<medical_guidance>` system prompt text) for Claude Sonnet 5.6 and for the group containing Claude Sonnet 5.5, Claude Opus 5.5 and Claude Fable 5.1. The Claude Haiku 5.5 block gives the same rationale but says dosing depends on the child's age or weight.